**The lbo-model skill and its template-first approach**

Anthropic's GitHub repository anthropics/financial-services contains an agent plugin called model-builder, and one of its skills is lbo-model. A skill here is a set of written instructions for Claude. This one covers completing LBO (Leveraged Buyout) model templates in Excel for private equity transactions, deal materials, or investment committee presentations. It fills in formulas, validates calculations, and applies professional formatting standards that adapt to any template structure.

Work under the skill begins with a template check. If the user has attached a file such as `LBO_Model.xlsx`, Claude is told to copy it, use its structure exactly, and populate it with the user's data. Building from scratch is ruled out whenever a template is provided, even if the template seems complex or has more features than needed. In that case Claude copies it and adapts it to the user's requirements, and it does not invent a layout of its own.

With nothing attached, the skill supplies the question to ask: *"Do you have a specific LBO template you'd like me to use? If not, I can use the standard template which includes Sources & Uses, Operating Model, Debt Schedule, and Returns Analysis."* The standard template is the file `examples/LBO_Model.xlsx`, which Claude copies and fills with the user's assumptions.

Once the template is settled, the model is built one section at a time. Claude completes a section fully, shows the user what was built, runs that section's verification checks, and gets confirmation before starting the next. The skill forbids building the entire model end-to-end and presenting it afterward. Later sections depend on earlier ones, so an error in Sources & Uses that surfaces after the returns are already built means rework everywhere.